**Once I add the Productboard connector, Claude can read everything in our workspace, right?**

No. With the Productboard connector, Claude sees only what you can see in Productboard, so its view of feedback, features, initiatives and specs matches your own access and goes no further. Something hidden from you in Productboard stays hidden from Claude too. There is also a step that comes before any of this: a workspace admin needs to turn on MCP access in Productboard first. Until an admin has done that, the connector cannot be used, so if you are not an admin yourself, that is the person to ask.